Since she is already supplying a voice sample, Mei, who coordinates volunteers for a food bank, assumes she can switch sound generation off for the later clips of her recruitment video.

That would be a mistake in the QuickDesign voice-continuity workflow. Passing reference audio to Seedance 2.0 R2V (reference-to-video), through `audio_urls` or the QuickDesign CLI's `--reference-audio` flag, does not replace the need for `--generate-audio` to be on. The QuickDesign skill's voice-continuity reference describes the audio file as a character anchor: it guides what the voice sounds like, while each segment still generates its own dialogue audio from the quoted speech in its prompt. Because `--generate-audio` is on by default, Mei leaves it as it is and adds `--reference-audio` with segment 1's extracted file.